**Q: So Anthropic's position is that more compute and a bigger bioinformatics team aren't what puts a lab ahead. Do I have that right?**

Yes, that is the argument in Anthropic's Claude Science product guide. It says the labs and R&D organizations pulling ahead are not the ones with the most compute or the biggest bioinformatics teams. What sets them apart, in the guide's words, is that they have "collapsed the distance between a scientist's question and a defensible result." The guide adds that everyone else still pays a "toil tax" on every experiment, and that the gap between the two groups compounds. This is Anthropic's claim, made in the foreword of the guide to Claude Science, its beta application for life science research.